# Code review: an alerts tool in a Java STDIO MCP server

A pull request adds a tool to a Model Context Protocol (MCP) server written in Java with Spring AI. A tool is a function that the language model can call with the user's approval. The server is STDIO-based.

```java
@Tool(description = "Get weather alerts for a US state")
public String getAlerts(String state) {
    System.out.println("Processing request");
    // fetch and format active alerts
}
```

**Blocking: remove the print call.** `System.out.println()` writes to standard output, and so does `System.out.print()`. In a STDIO-based server, anything written to stdout corrupts the JSON-RPC messages and breaks the server, so neither method may appear anywhere in this codebase.

**Blocking: log somewhere safe.** If the message is worth keeping, send it through a logging library whose destination is stderr or a file. Swapping in a library is only half the fix. Check its configuration too, and confirm that no configured logging library will write to stdout.

**Approved: the `@Tool` annotation.** Marking the method with Spring AI's `@Tool(description = "...")` is how a tool is defined, and it keeps MCP tools easy to create and maintain. The forecast method follows the same pattern: `@Tool(description = "Get weather forecast for a specific latitude/longitude") public String getWeatherForecastByLocation(double latitude, double longitude)`.

**Suggested: describe the parameter.** The name `state` does not say what format is expected. Spring AI's `@ToolParam` annotation attaches a description to a single parameter.

The revised method:

```java
@Tool(description = "Get weather alerts for a US state")
public String getAlerts(
    @ToolParam(description = "Two-letter US state code (e.g. CA, NY)") String state
) {
    // fetch and format active alerts
}
```